Who will use the dashboard, which numbers matter most, and what should viewers filter or slice by? Those questions about audience, key metrics and dimensions are three of five that Claude settles before building. The other two cover purpose (executive overview, operational monitoring, deep-dive analysis or team reporting) and where the data comes from (live query, pasted data, CSV file or sample data). Together they form step one of `/build-dashboard`, a skill of the Data Analyst plugin in anthropics/knowledge-work-plugins.